Priya leads a team moving an old billing service to a new language. Her rules for the port have just been through their trial run, and she wants to know which instructions to hand Claude to begin converting the whole codebase.

In the Claude Code Migration Kit, Anthropic's GitHub repository `anthropics/code-migration-kit-with-claude-code`, that job belongs to `prompts/04-translation-kickoff.md`. The kit is a set of prompts, templates and scripts for large-scale language migrations with Claude Code, organized as six steps. The translation kickoff prompt is used at Step 3, the translation step, and only after the stress test has been signed off. The order matters because the prompt requires an amended `RULEBOOK.md`, the document of translation rules that every agent reads. If Priya's stress test is still awaiting sign-off, it is too early to run this prompt.